The `/analyze-swap-curve` command in the LSEG Financial Analytics Plugin (anthropics/financial-services) relies on three LSEG tools. `ir_swap` handles swap pricing, `interest_rate_curve` supplies interest rate curves, and `inflation_curve` supplies inflation curves. For domain knowledge the command points to a separate skill named swap-curve-strategy, which covers curve analysis and trade construction. The command also refers to CONNECTORS.md for the available tools.